**What do prompt cache writes and reads cost on Claude Opus 4.6?**

Prompt caching on Claude Opus 4.6 has three prices, each per million tokens (MTok):

| Operation | Price |
| :-- | :-- |
| 5-minute cache write | $6.25 / MTok |
| 1-hour cache write | $10 / MTok |
| Cache read | $0.50 / MTok |

Compare those with the model's base input price of $5 / MTok. Both kinds of write cost more than ordinary input, and the 1-hour write is double the base rate. A read is 10% of the base input price on Claude Opus 4.6. These figures belong to this model only. Cache read pricing differs across Claude models, and on Claude Opus 5.6, for instance, a read is 5% of base input.